Lena, a staff engineer, is fairly sure she wants Kafka. She is tempted to ask only for a write-up supporting it, though she knows a skeptical teammate will ask what else was on the table.

The `/architecture` skill in Anthropic's Engineering plugin, which creates Architecture Decision Records (ADRs), advises naming the options even when leaning one way. The tip reads: "Even if you're leaning one way, I'll give a more balanced analysis with explicit alternatives." Following it, Lena names the competitor alongside her favorite:

```
/architecture Should we use Kafka or SQS for our event bus?
```

Naming both suits the skill's ADR template as well, because its Options Considered section assesses each option in the same format and its Trade-off Analysis section compares them.